**`TRACEPARENT` forwarding to shell commands**

`TRACEPARENT`, the variable that carries W3C trace context, does not stop at the Claude Code CLI in a Claude Agent SDK run. When trace-context propagation is enabled, the CLI forwards it to every Bash and PowerShell command it runs. A command launched through the Bash tool that emits its own OpenTelemetry spans gets those spans nested under the `claude_code.tool.execution` span wrapping the command. That span name belongs to beta tracing and may change between releases.